**How do I put a spending cap on a session with the Python SDK? I'm new to Claude Managed Agents.**

Pass the optional `budget` field when you create the session. Managed Agents is in beta (header `managed-agents-2026-04-01`), and the Python call lives under `client.beta`:

```python
session = client.beta.sessions.create(
    agent=agent.id,
    environment_id=environment.id,
    budget={
        "type": "limit",
        "max_list_cost": {"amount": "125", "currency": "USD"},
    },
)
```

This example caps the session at $1.25, because `amount` is counted in US cents. The budget object has two fields. `type` never varies: it is always `"limit"`. `max_list_cost` holds the cap itself, which is compared against the session's consumption priced at public list rates.